**`MemberListResponse` (Claude Compliance API)**

`MemberListResponse` is an object type in the Claude Compliance API. It belongs to the List Compliance Group Members endpoint, which is called with `GET /v1/compliance/groups/{group_id}/members` to list the members of the group identified by `group_id`. The API reference describes the object as "Group member for compliance responses." In other words, a `MemberListResponse` represents a member of a group as that member appears in compliance responses.